**Troubleshooting: setup for an MCP tunnel in Claude Enterprise left something wrong**

These cases concern `setup`, the setup component of the tunnel stack used by MCP tunnels in Claude Enterprise. It connects to `api.anthropic.com` over TCP 443 on each run with a setup token, a credential for running setup.

*The domain or ID is wrong.* When setup has stored an incorrect domain or ID, the stored value can be corrected. Anthropic documents this under its own topic, "Wrong domain or ID", separately from the other setup repairs.

*Setup has to be repeated.* Running setup again is one of the documented setup repairs. Before the new run, confirm that outbound TCP 443 to `api.anthropic.com` is still open. Tunnel credentials have set lifetimes, so check the token you plan to use against the lifetimes listed under "Limits and credentials".

*A certificate authority (CA) is no longer in use.* An unused CA can be revoked, which is also covered under "Setup repairs". A later CA replacement involves a run of `setup` with a setup token, so it needs the same outbound connection as the first run.

*Setup fails with 403.* If your organization has a Claude IP allowlist, Anthropic checks the egress address when setup runs, and a missing address produces this failure. An Owner or Primary Owner adds the egress address of each cluster, host, or forward proxy.

*A forward proxy intercepts TLS.* The proxy must pass the `anthropic-beta` header unchanged in the setup component's requests to `api.anthropic.com`, and the `Authorization` header should stay out of its logs.